Too few unspliced reads, cells sitting at steady state, or technical issues may each lie behind an RNA velocity plot whose streamlines are random or chaotic and whose results do not correlate with known markers. Unspliced reads come from newly transcribed RNA that retains its introns. These are presented as possible causes by the scvi-tools skill in Anthropic's bio-research plugin, whose reference on the veloVI method labels this pattern a poor velocity signal.